**Random held-out slice in a hill-climbing eval**

A random held-out slice is a randomly chosen portion of an eval's inputs that is set aside from the rest. It is part of one of two routes to adequate resolution in a Claude app eval meant for hill-climbing (iterative improvement): use fifty or more inputs and hold out a random slice. The alternative is a smaller input set with more repetitions per input. The two routes reach the same resolution, since a pass-rate's noise floor is about `1/sqrt(n·reps)` for `n` cases and `reps` repetitions.